**Where to create an app that uses sign-in with Claude**

An organization on the first-party Claude API is the place to create an app whose users sign in with Claude. Claude Models on Google Cloud (Anthropic managed) lacks support for that beta feature, called signing in with Claude. A design for this platform also can't depend on three other features that are absent from it: MCP tunnels, the workload authorization grants beta, and the linked billing beta.